Priya runs support for a furniture retailer. Her agents keep copying questions out of Slack into a separate AI chat, and each person who wants tool access has to configure it alone. New hires lose their first morning to that setup.

Claude Tag fits this team. It is Claude working inside the team's Slack channels. An organization Owner gives Claude Tag its own accounts to the tools the team uses, so Claude arrives already able to act. After that, anyone in a channel can tag it into a problem without setting anything up.

For Priya's agents, the step is to type `@Claude` in a message in the support channel and say what they need in that same message. The Owner handles the accounts, so Priya's first move is to ask the organization's Owner to provide them for the team's tools.